Offer another login method and say only that sign-in didn't complete: that is the right response when a person returns to your app from signing in with Claude (beta) without an approval. The person may have turned the request down, but it is also possible that they can't approve it at all, so blaming their choice could be inaccurate. Both situations arrive on the redirect as the same error, `access_denied`.